**Planning a `self_hosted` environment for Claude Managed Agents. Do I have to provide shell and file handling myself, or does Anthropic still cover that?**

You provide it. The environment type decides where the file and bash tools of the prebuilt toolset, `agent_toolset_20260401`, execute:

- In a `cloud` environment, Anthropic runs them on the session's container.
- In a `self_hosted` environment, your own worker both supplies and runs them.

So a shell command or a file write in a self-hosted session is your worker's job, while the same call in a cloud session is handled by Anthropic. The web tools are the exception to this split: `web_search` and `web_fetch` run on Anthropic's servers in both environment types, and your worker does not need to implement them.